**Q: Experienced Claude Code users: how do you split content between SKILL.md and the rest of the skill folder?**

Keep `SKILL.md` lean and let it describe what to do. The heavy material goes into side files in the same folder, and it comes in two kinds. Long explanations belong in something like a `reference.md`, linked from `SKILL.md`, which Claude reads only when it needs the depth. Executable scripts, such as a `check.sh` that runs all of a verification skill's checks, are executed by Claude without their contents loading into context. In short, the main file carries the procedure, and the side files carry the depth and the tools.